Nadia runs marketing for an online furniture shop whose campaign data sits in Eulerian Technologies. She wants to ask about that data the way she would ask a colleague, in ordinary sentences.

Eulerian Marketing Platform answers that wish. It is an MCP integration listed on the Claude marketplace at claude.com/marketplace/plugins/eulerian-marketing-platform, and it connects Claude directly to a user's Eulerian Technologies account. According to the listing, the connection gives conversational access to the full suite of Eulerian's marketing analytics, attribution and activation tools. Nadia can ask Claude in plain English about four kinds of Eulerian data: analytics, multi-touch attribution, audience segments and campaign activation. To begin, she opens the listing and selects "Add to Claude".